Before committing to a library, the lead engineer of a furniture-resale marketplace wants to try converting two listing titles into meaning-capturing vectors straight from a terminal. Such vectors are called embeddings. Anthropic does not provide an embedding model, so Claude Platform's embeddings guide uses Voyage AI, whose models answer HTTP requests through the Atlas Embedding and Reranking API.

With a model API key from MongoDB Atlas stored in `VOYAGE_API_KEY`, one `curl` command is enough:

```bash
curl https://ai.mongodb.com/v1/embeddings \
  -H "Content-Type: application/json" \
  -H "Authorization: Bearer $VOYAGE_API_KEY" \
  -d '{
    "input": ["Oak dining table", "Velvet armchair"],
    "model": "voyage-4",
    "input_type": "document"
  }'
```

Two headers are sent: the JSON content type and the key as a bearer token. The body names the texts in `input`, the model `voyage-4`, and the `input_type`. Keys scoped to a geography are the exception to this address; they use that geography's endpoint.